**The Enterprise AI Transformation Guide: Anthropic's three-step approach**

"The Enterprise AI Transformation Guide", an Anthropic resource listed as a 33-minute read, says that Anthropic has developed a three-step approach to driving enterprise AI transformation at scale. Anthropic calls the approach "proven", a description that is the company's own. The guide says the approach was developed while Anthropic worked alongside industry leaders, and it names three of them as examples: Cox Automotive, Thomson Reuters and NBIM.